After wiring an existing service into a Claude Code plugin, Lucas, who runs IT for a veterinary clinic group, wants to read about the underlying protocol and find a software kit for it. He is unsure where to look beyond the plugin guide.

The mcp-integration skill in the plugin-dev plugin, part of the GitHub repository anthropics/claude-plugins-official, points to external resources for the Model Context Protocol (MCP), which connects plugins to external services and APIs through structured tool access:

- The official MCP docs are at https://modelcontextprotocol.io/.
- The Claude Code MCP docs are at https://docs.claude.com/en/docs/claude-code/mcp.
- The MCP SDK is the package `@modelcontextprotocol/sdk`.

Lucas has the official docs for the protocol, the Claude Code docs for MCP in Claude Code, and the package for his kit. Alongside these, the skill names `claude --debug` and the `/mcp` command for testing.